**Comparing three per-user override keys in the Claude for Office bootstrap response**

A bootstrap endpoint is an HTTPS GET handler that an organization hosts for the Claude for Office add-in. The add-in calls it at startup, and the JSON it returns overrides the manifest (the org-wide add-in configuration) for that user. The `/claude-for-msft-365-install:bootstrap` command in the anthropics/financial-services repository documents three keys that mirror manifest keys.

| Key | Contents | What must be listed |
|---|---|---|
| `disabled_features` | Array of feature slugs to lock, in the manifest key's vocabulary | Org-wide slugs, repeated |
| `available_models` | Array of model ids and/or `{id, label}` objects for the model picker | Every model the user should keep |
| `access_policies` | Native array of allow/deny statements | Org-wide statements, repeated |

All three replace the manifest's value for that user, and none of them is added to it. A feature lock looks like this:

```json
"disabled_features": ["skills.authoring"]
```

The model picker key has the same semantics and entry forms as its manifest counterpart, and one array can mix the two forms:

```json
"available_models": [{ "id": "claude-opus-4-8", "label": "Opus 4.8" }, "claude-sonnet-5"]
```

`access_policies` has a type requirement: it is passed as a real array, not as a string. The statement below denies add-in access to an open file identified by its MIP label GUID, with `<guid>` standing in for the actual value:

```json
"access_policies": [
  { "effect": "deny", "action": "addin.access",
    "resource": { "type": "open_file",
      "identifiers": [{ "type": "mip_label_guid", "equals": "<guid>" }] } }
]
```